A construction-scheduling vendor hosts everything on Azure. Its planning agents run on a self-hosted Claude Managed Agents server and call outside services with stored keys, which the operations lead would like to see in Azure Key Vault with the rest of the company's secrets.

Those stored keys are vault credentials, and the server puts their secrets in its database unless the settings file contains a `secret_store` section. The Azure version is:

```yaml
secret_store:
  type: azure_key_vault
  vault_url: https://my-vault.vault.azure.net
  prefix: cma-server-prod--
```

`type: azure_key_vault` picks the backend. `vault_url` is the address of the key vault, and `prefix` is the name prefix under which the server writes each new credential's secret. The database retains just a reference. Since an Azure role covers a whole key vault and not a prefix, `vault_url` should point to a key vault dedicated to this deployment.